# How to get a vendor contract redlined in a Claude chat

Redlining means marking up a contract with proposed deletions and insertions so that the other party can see what you want changed. Claude can read an agreement the way a legal team would. It flags risks, suggests protective edits, and explains in plain English what each term means for your business.

**Step 1: Share the contract.** If the file is in Google Drive, enable the Google Drive integration, click the (+) button in the chat bar to browse your Drive files, and select the contract. You can also paste the Google Doc link into your prompt, or drag and drop the file into the chat box area.

**Step 2: Describe your situation.** Give Claude your business context and name the parts of the deal that worry you, so that it can identify what matters most in your case. For example: "I'm reviewing a vendor services agreement for our marketing automation platform. We're a Series B startup with limited budget flexibility." Then state your goals, such as avoiding lock-in, keeping ownership of your data and paid work, and being able to adjust or leave.

**Step 3: Specify the output.** Spell out the document you want back:

```
Create a new file that is an exact copy of the contract with track
changes enabled. The redlines should show deletions (strikethrough red
text) and insertions (underlined colored text). Use a script to create
real comments or suggestions in the margins of the doc for each edit
explaining the issue. Flag anything that could bite us later.
```

These instructions ask for a separate copy of the contract in which every change is visible and carries its own explanation in the margin.